**I keep mixing up `AddAnAudio` and `AddAudioItem` in the Zoom Phone API. I figured `AddAudioItem`, being singular, was the text-to-speech one. Have I got that right?**

It's the other way around. `AddAnAudio` adds an audio item for text-to-speech conversion, while `AddAudioItem` is the `/batch` endpoint that adds audio items. The Phone reference in the Zoom plugin for Claude lists both among the 6 operations of the Audio Library tag. Listing and creating happen under a user, and a single item is read, updated or deleted by its own ID:

```
GET    /phone/users/{userId}/audios        ListAudioItems
POST   /phone/users/{userId}/audios        AddAnAudio
POST   /phone/users/{userId}/audios/batch  AddAudioItem
GET    /phone/audios/{audioId}             GetAudioItem
PATCH  /phone/audios/{audioId}             UpdateAudioItem
DELETE /phone/audios/{audioId}             DeleteAudioItem
```